**We maintain Managed Agents event listeners in four languages. One cheat sheet, please: how do we detect an agent message after upgrading to Claude API version 2026-10-21?**

The single-member enums you compared against are gone, so each listener for these beta events checks the value `agent.message` directly.

Go SDK v2:

```go
switch event.Type {
case "agent.message":
}
```

PHP SDK:

```php
$event->type === 'agent.message';
```

Ruby SDK v2, where it is a symbol:

```ruby
event.type == :"agent.message"
```

Java SDK v3, where `type()` is gone and `_type()` returns a `JsonValue`:

```java
if (message._type().equals(JsonValue.from("agent.message"))) {}
```

Only the SDK types changed. The JSON that each SDK sends and reads is the same as before the upgrade.